Someone who wants a Claude Code conversation on Haiku 5.5 compacted earlier than usual has to lower a threshold. Left alone, the session keeps growing until roughly 400K tokens, and sometimes beyond that, before compaction happens. The threshold to change is the auto-compact window, the fill level at which Claude Code compacts, and a smaller value set for that model brings compaction forward.